To reproduce bug reports, a bike-share support team exports a rider's saved chat from production and continues it in a contractor's sandbox, which runs under an unrelated account. Both sides use Claude Fable 5.2, and the export includes every `thinking` block.

The sandbox run isn't a faithful replay. Thinking blocks from Claude Fable 5.2 are tied to the account that produced them, and the API drops any that came from another account. The contractor's requests therefore continue the chat without the reasoning from the production turns, even though the blocks were copied exactly.

A stored conversation should be replayed through the account that produced it, or through an account linked to that one. The team records the producing account alongside each saved chat and runs its reproductions there, so that the `thinking` blocks it sends back are kept.